**Q: Checking my notes on the Claude API beta types: one error code for an invalid MCP server name, and a separate one named for MCP servers being disabled for the organization. Is that accurate?**

Yes. The Claude API's Beta reference defines an error details object for each of these two MCP-related codes:

```
BetaMCPServerNameInvalidErrorDetails
  error_code: "mcp_server_name_invalid"

BetaOrganizationMCPServersDisabledErrorDetails
  error_code: "organization_mcp_servers_disabled"
```

An error details object carries an `error_code` field fixed to one string. The string `mcp_server_name_invalid` belongs to `BetaMCPServerNameInvalidErrorDetails`, and `organization_mcp_servers_disabled` belongs to `BetaOrganizationMCPServersDisabledErrorDetails`. Note that only the first code begins with `mcp_`; the second begins with `organization_`.